**Seeing refusal categories in traces and passing a plain map as a tool schema**

A developer who wants the refusal category recorded on OpenTelemetry spans, or who prefers to define a custom tool's input schema as a plain map, needs a release of the Anthropic Python SDK from 2026-12-14 or later. The span addition was made in the client, while the schema change was made in the SDK's types. Both first shipped in version 2.21.0.